A script that triggers a Claude Code routine over HTTP gets its response at session creation, not at the end of the work. No output from the session is streamed back over the request, so receiving a reply shows that a session exists and says nothing about whether it has finished. This is how the experimental routine fire endpoint of Claude Code on the web behaves.